Stopping early or logging when a tool fails in Python means seeing the results before the beta tool runner forwards them to Claude. Inside `for message in runner:`, wait for a `tool_use` stop reason, fetch the `{"role": "user", "content": [...]}` dict, and test each block with `block.get("is_error")`. Raising ends the loop, while logging leaves the error for Claude. The dict comes from `generate_tool_call_response()`.

```python
for message in runner:
    if message.stop_reason == "tool_use":
        tool_response = runner.generate_tool_call_response()
        if tool_response is not None:
            for block in tool_response["content"]:
                if block.get("is_error"):
                    logger.error(f"Tool error: {json.dumps(block['content'])}")
```